**Q: Aren't telemetry destinations beta-only in the Anthropic PHP SDK? I assumed the beta resource was my only option.**

That stopped being the case with version 1.22.0, released on 2026-12-16, which added support for telemetry destinations outside beta.

The beta resource changed in that release too. It stopped sending a beta value by default, its deprecated fields were removed, and it took on the same fields as the generally available API. If you stay on the beta resource, update code that used the removed fields: `last_error`, `last_error_at` and `last_success_at` are read under `delivery_health.traces`, and the API's response to a delete has `telemetry_destination_id` instead of `id`.